**Why only the first EKS release owns the RuntimeClass**

Helm will not create an object that belongs to a different release, and a RuntimeClass is cluster-wide, not tied to a namespace. On EKS this leaves the first release of the `cma-sandboxes` chart, which runs self-hosted Claude Managed Agents sandboxes, as the single creator of the RuntimeClass. Switching creation off for everyone at once backfires: the first release would drop the RuntimeClass at its next upgrade, and the sandboxes of every environment run under it. The line to keep out of the shared settings file is therefore `runtimeClass.create: false`; later releases use `--set runtimeClass.create=false` individually.